**Code review: classifying Claude API errors in a Python service**

The change under review calls the Claude API through the Python SDK and decides what to do by searching the error message:

```python
except anthropic.APIStatusError as e:
    if "rate" in e.message:
        ...
```

**Comment 1: drop the string matching.** Catching a typed class is right, but inspecting message text is not. Every subclass of `APIStatusError`, the class that covers non-2xx HTTP responses, carries a `.type` property. It holds the API error type string, which is the name that the API assigns to a category of error. Comparing against that name classifies the failure without reading the message or the status code.

**Comment 2: handle overload as well.** The service currently ignores the case where the API is temporarily overloaded. Suggested replacement:

```python
except anthropic.APIStatusError as e:
    if e.type == "rate_limit_error":
        ...  # handle rate limiting
    elif e.type == "overloaded_error":
        ...  # handle overload
```

**Comment 3: use the exact names.** Besides `"rate_limit_error"` and `"overloaded_error"`, the property can return values such as `"invalid_request_error"` and `"authentication_error"`. These are whole strings to compare with `==`.

**Comment 4: keep billing and permission apart.** If more branches are added, note that two types belong to neighbouring status codes. A `"billing_error"` arrives as HTTP 402 and signals a billing or payment problem. A `"permission_error"` arrives as HTTP 403 and means that the action is not allowed for the credential. Neither is retryable, but they have different causes, so one shared branch would hide useful information.